**Test plan for a Python service that compacts conversations on demand**

*Feature under test:* on-demand compaction (beta) on the Claude API, where a dedicated request returns a signed `compaction` block that summarizes the history. The service uses the Python SDK and `claude-opus-5-6`:

```python
import anthropic
from anthropic.types.beta import BetaMessageParam

client = anthropic.Anthropic()

def summarize(history: list[BetaMessageParam]):
    return client.beta.messages.create(
        model="claude-opus-5-6",
        max_tokens=16000,
        betas=["compact-2026-09-04"],
        messages=history,
        compaction={"type": "summarize"},
    )
```

**Test 1, request fields.** Assert that the call goes through `client.beta.messages.create` with `betas=["compact-2026-09-04"]` and `compaction={"type": "summarize"}`.

**Test 2, token ceiling.** Assert that `max_tokens` is 16000 or higher. The value limits the entire call, thinking included, and a call that hits the limit returns no summary. Claude Opus 5.6 writes long summaries, so 16,000 is its minimum. At the `xhigh` or `max` effort level it needs at least 64,000 and a streamed response.

**Test 3, history after compaction.** Build the next request and assert three things: the block is first in `messages`, none of the summarized messages remain, and the new user turn comes after the block. Claude then reads the summary in the place of the removed messages.

**Test 4, stream parser.** Feed it a `content_block_start` event holding the complete block, then `content_block_stop`, with no `content_block_delta` in the sequence. Assert that the whole block is captured. Repeat with a `ping` before the first event, and again with one between the two.